The `content` array of a `search_result` block in the Claude API holds the material that Claude can cite, and it holds text only. Every item must be a text block whose `type` is `"text"` and whose `text` is a non-empty string. Images and other media are not supported inside this array.

```json
{
  "type": "search_result",
  "source": "https://example.com/article",
  "title": "Article Title",
  "content": [{"type": "text", "text": "The actual content of the search result..."}]
}
```